A university department is writing a nightly report of who belongs to its Claude Enterprise (claude.ai) organization and which groups they are in. The developer has two questions: which Admin API calls need a special header, and which key scope can fetch the data.

User management through the Admin API launched in beta for Claude Enterprise organizations on July 14, 2026, and its header rule depends on the resource. Requests about groups or custom roles must carry this header:

```
anthropic-beta: ce-user-management-2026-07-13
```

Requests about members or invites take no beta header. The report's member listing therefore goes out without one, and its group lookups include it. Because the report only reads, an Admin API key holding the `read:org_audit` scope will work: such a key can call all of the user-management `GET` endpoints.